For a Claude agent whose job includes actually sending payments, the safeguard is human approval of every payment call rather than a prompt rule forbidding payment. The agent's system prompt still carries Anthropic's "Payments, account numbers, and financial records" block, minus the wording that bars Claude from releasing money and hands the release to a person. Exactly two sentences come out: the one that begins `Never initiate` and the one that begins `Prepare the payment request`. Everything else in the block, including the rules on account numbers, reports and messages, stays verbatim.